Imported scheduled tasks that had been on Auto or Skip all approvals landed on Auto in Claude Desktop starting with v5.11492.0, released 2026-11-12. The condition differed by surface: Cowork tasks needed an explicit `true` in `autoModeEnabled`, while Code tasks needed that key not to be `false`. The same release let most copied Cowork and Chat sessions carry on without asking for confirmation, provided v5.11492.0 or later had done the copying. Both behaviors applied to `automatic3pImport` in the `claudeAiImport` key.